Suppose a Claude Enterprise member belongs to two identity provider groups, one mapped to User and one mapped to "Custom." That member is governed by the custom roles assigned to their groups in Claude, because "Custom" wins when both mappings apply. Someone whose groups map only to User is governed by the organization-level capability settings instead. These rules apply to organizations that assign roles through group mappings.